**A teammate says we have to fork the whole Anthropic Java SDK to change its OkHttp setup. True?**

No fork of the whole SDK is required. First check whether the SDK's network options already cover what you want, since those are worth trying before you replace the default HTTP client. If they fall short, a customized `OkHttpClient` takes three steps:

1. Swap the `anthropic-java` dependency for `anthropic-java-core`, the artifact with the core logic and no OkHttp dependency.
2. Take the `OkHttpClient` class from the `anthropic-java-client-okhttp` artifact, copy it into your own code, and make your changes there.
3. Construct `AnthropicClientImpl`, or `AnthropicClientAsyncImpl` for asynchronous use, with your customized client.

Only that one class gets copied; the core logic still comes in as an ordinary dependency.